**Finding a file's modification time in a Claude Code mod**

To learn when the files in a folder last changed, a Claude Code mod can read the `mtimeMs` field of a directory listing, which counts milliseconds since the epoch. Only files get a real time there; every entry that is not a file reports `0`. The field arrives alongside `name`, `kind`, `size`, and `isLink`. The listing comes from `$.fs.list(path)` in the mods API, which hooks receive as `$`. One call covers a single directory and does not descend further, so nested directories need calls of their own.

```javascript
// Inside a hook
const top = await $.fs.list('docs')
const nested = await $.fs.list('docs/guides')
```